Residents keep asking a homeowners' association bot about fence heights and parking rules. The bylaws PDF is already uploaded, and the developer now needs to attach it to each question, label it, and have Claude cite it.

For a PDF or text file stored with the Claude Files API, the Messages API uses a content block of `"type": "document"` whose `source` has `"type": "file"` and the upload's ID as `file_id`. Two fields are optional: `title` names the document, and `"citations": {"enabled": True}` turns on citations. In Python (SDK 0.124.0 or later, no beta header):

```python
import anthropic
from pathlib import Path

client = anthropic.Anthropic()
uploaded = client.files.upload(file=Path("bylaws.pdf"))

content = [
    {"type": "text", "text": "How tall can a fence be?"},
    {
        "type": "document",
        "source": {"type": "file", "file_id": uploaded.id},
        "title": "HOA Bylaws",
        "citations": {"enabled": True},
    },
]
```

That list becomes the `content` of a user message. Amazon Bedrock and Google Vertex AI lack the Files API.